**Overriding the saved advisor choice in Claude Code**

Claude Code stores the model that answers its server-side advisor tool (deprecated, turning off from January 2027) in the `advisorModel` setting, and two mechanisms outrank that stored value. For a different advisor during a single session, start the session with the `--advisor` flag, which wins over the key. For no advisor at all, whatever the settings files say, use the environment variable `CLAUDE_CODE_DISABLE_ADVISOR_TOOL`. If `advisorModel` names a model yet the advisor stays off, check for that variable, because the key can't re-enable what it disables.